**`kubectl rollout restart`: required for a new token, not a new certificate**

`kubectl rollout restart` is the step that applies a manually rotated tunnel token on a Claude Platform MCP tunnel (research preview) deployed with Anthropic's Helm chart. Run it once the `mcp-tunnel-token` Secret holds the new value:

```bash
kubectl -n mcp-tunnel rollout restart deploy/mcp-tunnel
```

Server certificates do not need this command. The tunnel's proxy hot-reloads its certificate from the Secret mount, whether the CronJob renewed it automatically or an operator renewed it by hand, so the Deployment keeps running as it is.